**The `clear_at` field: valid role and values**

`clear_at` is a beta field of the Claude Messages API (header `mid-conversation-system-clear-at-2026-08-21`) that controls whether a system message stops rendering. It is valid only on `role: "system"` messages and takes exactly two values, `"next_user_message"` or `"never"`. Setting it on a message with another role returns `clear_at is only permitted on role 'system' messages`. Any other value returns `Input should be 'next_user_message' or 'never'`.